A Member of the Model Context Protocol (MCP) project wants a friend to take on ownership of part of the project. He plans to vouch for her personally and describe the role as "helping out wherever needed."

Both ideas conflict with the Maintainer nomination checklist in SEP-2148, the MCP Contributor Ladder (created 2026-01-15, status Final). Its identifying and approval fields read:

```
**Nominee:** [GitHub handle]
**Scope:** [Specific area]
**Sponsor:** [GitHub handle, must be Maintainer or Core Maintainer]

**Core Maintainer Approval:**
- [ ] Approved by Core Maintainers
```

The scope has to be a specific area, so a general offer of help won't fill that field. The sponsor must already be a Maintainer or Core Maintainer, which rules out someone who is only a Member. Sponsorship also doesn't finish the process, because Core Maintainers must approve the nomination. The checklist separately lists requirements that the nominee must meet.